**Q: IAM work is done. What goes in the manifest so the Claude Office add-in uses Bedrock?**

Three keys. The Bedrock path of the claude-for-msft-365-install setup wizard captures `aws_role_arn` and `aws_region` for the manifest. The role ARN points at the role the setup created and has this form:

```
arn:aws:iam::<account>:role/ClaudeBedrockAccess
```

The region is one with Claude model access, usually `us-east-1`. The third key is `entra_sso=1`, added when you generate the manifest. Bedrock needs it because the user's Entra ID token serves as the STS web identity, meaning the token presented to AWS to assume the role through `sts:AssumeRoleWithWebIdentity`.